**Two colleagues, two different next steps**

Two engineers at a logistics-software vendor each connected a cloud account to Anthropic on the same afternoon, and both saw the status **Linked** in the Verification Portal. They wonder whether anything remains, and assume that the answer is the same for both.

It depends on why each one linked. Linking can leave one more task:

* The first engineer linked an AWS account for the Cyber Verification Program. For that program, on an AWS account or a Google Cloud project, the remaining task is to turn on program access for the linked account.
* The second linked a Google Cloud project in order to send user profile IDs. Her remaining task is to tell the company's Anthropic account team which accounts or projects she linked.

The [Linked cloud accounts](https://platform.claude.com/docs/en/manage-claude/linked-cloud-accounts) guide covers turning on program access.